**Timeline: the IRC's Claude Enterprise pilot in Burkina Faso**

The International Rescue Committee (IRC) tested whether Claude could turn inconsistently formatted health facility data into visualizations that staff would trust and use. These are the stages reported in Anthropic's customer story on the IRC.

**2025: launch.** The IRC piloted a new approach to health data visualization, deploying Claude Enterprise to frontline health staff and measurement specialists. Burkina Faso was one of the pilots, supported by an in-kind license from Anthropic. The tool was an offline dashboard in a single HTML file, built around the local team's list of 15 core indicators.

**Length of the pilot.** From onboarding to active use, the Burkina Faso pilot ran about six months.

**February 2026: a spike in the data.** Respiratory infections jumped, with more than 25,000 pneumonia cases in one month. The team caught this through the dashboard's analysis of trends across several months, and traced it to unusually warm, dusty harmattan winds that came ahead of the usual seasonal peaks.

**The teams' view on ending.** The Burkina Faso teams had no intention of stopping. "The teams were clear that the pilot will conclude, but they want to keep going," said Kristy Crabtree, the IRC's global lead of technology for programs. "They can no longer do without the insights these analyses provide."

**Requests and plans.** At the time of the customer story, two other IRC teams, nutrition and economic recovery, had asked for the same approach to visualization. The regional measurement advisor was planning to deploy dashboards to other countries in West and Central Africa.